On a Friday evening, security manager Ingrid learns that personal data of EU customers has been exposed. She calls the in-house lawyer with two questions: who has to be told, and can it wait until everyone is back in the office?

The `compliance-check` skill in Anthropic's Legal Productivity Plugin (anthropics/knowledge-work-plugins on GitHub) summarizes the breach notification rule of the GDPR (General Data Protection Regulation) in two parts. The supervisory authority must be notified within 72 hours of becoming aware of a personal data breach. Affected individuals must be notified without undue delay if the risk is high.

By that account the 72 hours are counted from awareness, which for Ingrid's company is Friday evening. Telling the customers themselves is conditional on high risk. The skill does not provide legal advice and says current requirements should always be verified with authoritative sources.